Some applications depend on exchanges that feel rich and human-like to the person using them. For a product with that need, Anthropic points to the engaging style of the responses that Claude gives as a good fit. On Claude Platform, the latest models to build such an application on are Claude Haiku 5.5, Claude Sonnet 5.6, Claude Opus 5.6 and Claude Fable 5.2.